**Exclusions for the `thread` reply mode**

`thread` makes Claude Tag start a session in a thread under each new top-level message from a workspace member, though some messages don't start one. An organization might not have the mode at all. It's also never available in:

- a code channel, meaning one started from another channel;
- a channel shared with another organization or across workspaces;
- a channel in which Claude hasn't been used, including one that the same request sets up.

This applies to the beta Claude Tag API for Claude Enterprise organizations.